A coffee roaster's activity feed for Claude Enterprise cloud sessions looks upside down. The developer expected the freshest work at the top, and a few rows are older than the cutoff he sent.

Both results are normal for the Compliance API remote session list (`GET /v1/compliance/apps/sessions/remote`), which serves Claude Enterprise organizations. On this endpoint, `updated_at` holds the time of a session's latest transcript activity, the transcript being its prompts, responses, and tool calls and results. Sending `order_by=updated_at` with `updated_at.gte` or `updated_at.gt` returns the least recently active sessions first, unlike the default order, which is newest first by `created_at`. Sessions that were last active shortly before the time passed can be included too.

His parser needs no change, since entries carry the same fields in either order. For a newest-first display, he collects the pages and sorts them in his own code.